**We switched models and edited a tool in the same deploy, and now we get 400s from the Claude API. Which change is the suspect?**

Either one could be. Both touch parameters that the Claude API validates, and both have a known 400:

- `max_tokens` exceeds the model's limit. A value that one model accepted may be above what the newly chosen model allows.
- A tool definition has an invalid schema. The edit to your tool may have broken it.

Read the error's `message` field first, then revert one change at a time to see which clears the failure. A 400 carries the type `invalid_request_error` and is not retryable, so the fix is in the request: lower `max_tokens` to within the model's limit, or correct the tool's schema.